**`CLAUDE_CODE_MODEL_CATALOG=off`**

`CLAUDE_CODE_MODEL_CATALOG`, set to `off`, stops Claude Code from loading model settings from a signed file on downloads.claude.ai:

```
CLAUDE_CODE_MODEL_CATALOG=off
```

Loading from that signed file was introduced in Claude Code 2.1.311, released October 26, 2026. The change applied to Claude Code on four platforms: Bedrock, Mantle, Vertex and Foundry.